**What does a successful reply to `prompts/list` look like on the wire?**

Under the Model Context Protocol (MCP) specification version 2026-07-28, a server that succeeds in listing its prompts sends a `ListPromptsResultResponse`. The envelope has three fields: `jsonrpc`, always the string `"2.0"`; `id`, a `RequestId`; and `result`, a `ListPromptsResult` that carries the prompt list itself.

```ts
interface ListPromptsResultResponse {
  jsonrpc: "2.0";
  id: RequestId;
  result: ListPromptsResult;
}
```

The first two fields are inherited from `JSONRPCResultResponse`, the general type for a non-error JSON-RPC reply. The `result` field overrides the inherited one, narrowing it from a generic `Result` to `ListPromptsResult`.